Hana maintains automation for a chain of bike shops. Her script changes an inventory bot's role in a workspace, then prints only "done". She wants the log line to show which account, workspace and role came back.

The response already carries those details. A successful (HTTP 200) call to the Claude API's Update Service Account Workspace Member endpoint, in the beta organization API, returns a `BetaServiceAccountWorkspaceMember` object. An example response with placeholder IDs looks like this:

```json
{
  "created_by_actor_id": "created_by_actor_id",
  "implicit": true,
  "service_account_id": "service_account_id",
  "type": "service_account_workspace_member",
  "workspace_id": "workspace_id",
  "workspace_role": "workspace_admin"
}
```

In it, `implicit` is a boolean and `type` is `"service_account_workspace_member"`. Hana parses the JSON and logs `service_account_id`, `workspace_id` and `workspace_role` after each change.